**Why supply language documentation to Claude Fable 5.1**

Giving Claude Fable 5.1 access to a programming language's documentation, or otherwise describing what that language is and how it operates, addresses one cause of mistaken refusals. A developer working in an uncommon language who sees `stop_reason: "refusal"` on harmless requests should add this background. Less widely known languages are among the three situations in which the model's safety classifiers are more prone to false positives.